Claude.ai, Anthropic's web interface for Claude, runs in any browser and requires no setup. Anthropic's October 6, 2025 article "Optimize code performance quickly" advises starting a performance investigation there, before setting up complex profiling environments. The aim of this first step is to determine quickly whether the issue is algorithmic, structural, or configuration-related.